**Which beta union fields got renamed in the latest version of Anthropic's Go SDK?**

Six names lose a stray `s` in the latest Go SDK, part of the v2 line for Claude API version 2026-10-21:

| Older spelling | Latest spelling |
| --- | --- |
| `OfBetaManagedAgentsAgents` | `OfBetaManagedAgentsAgent` |
| `OfBetaManagedAgentsAdvisors` | `OfBetaManagedAgentsAdvisor` |
| `OfBetaManagedAgentsMultiagentSelfs` | `OfBetaManagedAgentsMultiagentSelf` |
| `OfBetaManagedAgentsAgentWithOverridess` | `OfBetaManagedAgentsAgentWithOverrides` |
| `OfBetaManagedAgentsModelConfigsEffortBetaManagedAgentsEffortLevel` | `OfBetaManagedAgentsModelConfigEffortBetaManagedAgentsEffortLevel` |
| `OfContainers` | `OfContainer` |

The container rename applies to the beta unions, so leave `MessageCreateParamsContainerUnion` alone: it still uses `OfContainers`. Constructors named after the first two fields lose the `s` as well. The remaining four fields have no constructor in v2, so only their field names need editing.